Recall and F1 score are the measures for validating prompt changes in a Claude Opus 4.8 code-review harness. Recall reflects how many real bugs get reported, and F1 combines recall with precision. Take a subset of your evals or test cases and iterate on the prompt against it, confirming that the expected gain shows up. This check is relevant because prompt wording can shift how many findings Claude Opus 4.8 reports, even when its depth of investigation stays the same.